The enterprise plugin pattern, illustrated by the `enterprise-devops` example in the plugin-structure skill of Anthropic's plugin-dev plugin for Claude Code, is recommended there for six situations. They are large-scale enterprise deployments, management of multiple environments, complex CI/CD workflows, integrated monitoring requirements, security-critical infrastructure, and team collaboration needs.